**`mcp-tunnel` shows up several times in the Kubernetes commands for the Claude Enterprise MCP tunnel. Is it the same thing each time? I'm still learning Kubernetes.**

The string is the same, but it names three things in a default install:

```bash
helm upgrade mcp-tunnel \
  oci://us-docker.pkg.dev/anthropic-public-registry/charts/tunnel:<chart-version>@<chart-digest> \
  -n mcp-tunnel \
  -f values.yaml &&
  kubectl -n mcp-tunnel rollout status deployment/mcp-tunnel
```

Right after `helm upgrade`, it is the Helm name. After `-n`, it is the namespace. In `deployment/mcp-tunnel`, it is the deployment whose rollout you watch.

If your tunnel was installed with another install name, put that name wherever `mcp-tunnel` appears, in each step and each command, including those of related procedures that you follow along the way.